**When `aud` doesn't contain the MCP server's URL**

Tokens from certain authorization servers never carry the Model Context Protocol (MCP) server's URL as their audience, because the product always uses an identifier of its own. Two values then stay separate. The `resource` field of the Protected Resource Metadata document, which clients fetch to discover the authorization server, remains the MCP server's URL. The audience check targets the product's identifier. No other MCP server may have that same identifier, which rules out one application registration shared across several servers.